Counting silent steps lets an app notice that its agent has stopped reporting. Each time Claude Sonnet 5.6 or another supported model makes a tool-calling step with no note for the user, the tally grows. This can happen even when the system prompt already says when notes are wanted. The app then asks Claude directly for a progress update, the between-calls note that the Messages API shows in beta, and it delivers that request as a turn-scoped system message.